**Identifying the resource in a webhook event from Ruby**

A Ruby webhook handler that needs to know which resource an event concerns should read the ID field named for that resource, for example `session_id` for a session. These named IDs were added to webhook event data on 2026-12-14 by Anthropic Ruby SDK 2.21.0. The older generic field, `data.id`, was marked deprecated in the same release.